Every request from a youth soccer league's fixture generator started returning a 400 error the day its model changed from Claude Sonnet 4.6 to Claude Sonnet 5. The Go code still reserves a set number of tokens for reasoning through `ThinkingConfigParamOfEnabled(budgetTokens)`.

That budget-based helper in the Anthropic Go SDK was accepted before because it is only deprecated on Sonnet 4.6 and Opus 4.6. It is removed on Sonnet 5 and later, Opus 4.7 and later, and Fable and Mythos 5, 5.1 and 5.2, where sending it produces a 400. All of these models, the two 4.6 models included, should use adaptive thinking, in which Claude decides when and how much to think:

```go
adaptive := anthropic.ThinkingConfigAdaptiveParam{Display: anthropic.ThinkingConfigAdaptiveDisplaySummarized}
// in anthropic.MessageNewParams:
Thinking: anthropic.ThinkingConfigParamUnion{OfAdaptive: &adaptive},
```

Pairing adaptive thinking with the `effort` parameter gives the developer control over cost and quality.